**Handling both reply shapes when a batch tool is offered**

Offered `get_weather`, `get_time` and a wrapper called `batch_tool`, `claude-sonnet-5-5` can reply in two shapes: parallel `tool_use` blocks calling the two tools directly, or one `batch_tool` block listing them as invocations. The client loop needs no branch for this. Anthropic's Claude Cookbook notebook "Encouraging parallel tool calls with a batch tool" (March 5, 2025) fills every result through one Python helper:

```python
{
    "type": "tool_result",
    "tool_use_id": tool_call.id,
    "content": process_tool_with_maybe_batch(tool_call.name, tool_call.input),
}
```

`process_tool_with_maybe_batch` unpacks and runs the invocations when the name is `batch_tool`, and otherwise runs the named tool directly. The batch tool itself is optional.